**Secrets are in the cluster, no federation involved. Which keys does the MCP tunnel chart's values file need now?**

Pull the defaults for Anthropic's chart for MCP tunnels on Claude Platform (research preview) first:

```bash
helm show values \
  oci://us-docker.pkg.dev/anthropic-public-registry/charts/mcp-tunnel \
  --version 2.1.0 > values.yaml
```

Manual provisioning then needs five settings: setup switched off, both Secret names, the tunnel domain, and your routes.

```yaml
setup:
  enabled: false

external:
  tunnelTokenSecretName: mcp-tunnel-token
  serverCertSecretName: mcp-tunnel-cert

gateway:
  config:
    tunnel_domain: YOUR_TUNNEL_DOMAIN_HERE
    routes:
      docs: http://docs-mcp.internal:8080
```

Each route pairs a name with the address of an upstream MCP server reachable from the cluster. If you are testing with the sample `hello-mcp` server, use `echo: http://hello-mcp:9000` as the route instead.